An engineer is writing the setup notes for an internal back-office tool at a furniture retailer. Some of the tool's requests concern the whole organization or user profiles, and she can't decide which workspace to attach to them.

For those requests she doesn't have to pick one. The tool runs on Claude Models on Google Cloud (Anthropic managed), the Claude API that Anthropic operates through a Google Cloud project. A workspace ID, the `wrkspc_` value in `ANTHROPIC_GOOGLE_CLOUD_WORKSPACE_ID`, is normally required there unless a base URL is set. Two groups of routes don't need it:

- organization-level routes, whose paths start with `/v1/organizations/`
- user profile routes, at `/v1/user_profiles`

The exemption concerns only the workspace ID. It doesn't widen what the platform offers, and most of the Admin API is not offered on this platform.